Cursor pagination in the Claude API comes in two schemes, and the endpoint determines which one applies.

| Scheme | Request | Response | Used by |
|---|---|---|---|
| Page cursor | `page` | `next_page` | Most Claude Managed Agents (beta) list endpoints |
| ID cursor | `after_id` / `before_id` | `has_more`, `first_id`, `last_id` | Message Batches, Models, several Admin API endpoints |

Each endpoint's reference page lists its exact pagination fields.